Marta, the only in-house lawyer at a furniture maker, notices that the company's AI policy says nothing about a tool her colleagues were cleared to use. Nothing in the policy forbids it either. She wonders how seriously to treat the silence.

The policy-monitor skill of the ai-governance-legal plugin, in the GitHub repository anthropics/claude-for-legal, has a category for this kind of gap. It classifies a gap as an ADVISABLE update when the AI policy is silent but not in conflict: the practice is defensible without updating, but cleaner with it. The skill treats the update as important when the practice affects external parties or creates a reasonable expectation.

One boundary matters for Marta. If an approved use case has no policy coverage and affects external parties, it meets the skill's definition of a REQUIRED update, where not updating creates a material misrepresentation.